The IT lead at a mid-sized publisher is asked to let the editorial staff write shared documents with Claude while keeping other departments out during a trial period.

The feature is Claude Docs, which lets people draft and edit documents with Claude and their colleagues. Owners and Primary Owners on Team and Enterprise plans turn it on or off in Organization settings > Artifacts. The IT lead needs one of those roles to change the setting.

Restricting it to the editorial staff depends on the plan. On Enterprise plans, owners can limit Claude Docs to specific groups with custom roles, which fits the trial. That option is for Enterprise plans; on a Team plan, owners have the on or off setting.

On Enterprise plans, Claude Docs turns on by default on October 15, 2026, and owners can turn it on before then.